**Design note: a gateway that learns its Claude API limits at runtime**

*Problem.* Our proxy in front of the Claude Messages API throttles traffic using numbers copied into a config file. Anthropic adjusts limits, and copied numbers drift out of date when that happens.

*Decision.* The gateway reads current limits from the Rate Limits API (part of the Claude Admin API) once at startup and again on a schedule. No limit values are hardcoded.

*Unit of throttling.* The API returns one entry per rate limit group. A model group gives several model versions one shared set of limits, so the gateway keeps counters per group and not per model. Groups also exist for the Message Batches API and the web search tool.

*Routing a request to a counter.* On `model_group` entries, `models` enumerates every model ID and alias charged against the group. The gateway searches those lists for the request's model string. A response might list both `claude-opus-4-5` and `claude-opus-4-5-20251101` in one entry, and both then draw on the same counters. Since Anthropic can move a model between groups, this mapping is rebuilt on each refresh.

*Counter key.* Counters are stored under the `id` inside the entry's `group` object, such as `rlg_01Kd5wMv8nSq2LcXy6tRfJ4b`. That value never changes and is identical across organizations and workspace overrides. We rejected the entry's own `id`, which varies by organization, and the `models` list, which changes.

*Counter sizes.* Each `{type, value}` pair in the group's `limits` list becomes one counter. A pair like `{ "type": "requests_per_minute", "value": 4000 }` names the limiter and supplies its configured ceiling.